# Pre-flight checklist: before adding a federation issuer in the Claude Console

In Workload Identity Federation, a federation issuer (`fdis_...`) registers an OpenID Connect (OIDC) identity provider with your Anthropic organization, so that JWTs signed by the provider may assert workload identity for calls to the Claude API. Settle these points before you create one.

- [ ] **Count your environments.** The typical layout is one issuer per environment. A production EKS cluster, a staging cluster and GitHub Actions make three issuers.
- [ ] **Don't add issuers for teams.** One issuer can carry many federation rules (the resources that bind an issuer to a service account), for instance one per team, namespace or permission level.
- [ ] **Copy the `iss` claim exactly.** The issuer URL is the precise `iss` value in the provider's JWTs. For GitHub Actions that looks like `https://token.actions.githubusercontent.com`.
- [ ] **Pick a JWKS source.** This setting controls how Anthropic gets the public keys for signature checks.

| Provider situation | JWKS source |
|---|---|
| Serves `/.well-known/openid-configuration` at its issuer URL | `discovery` (the default) |
| You want to name a JWKS endpoint directly | `explicit_url` |
| Not reachable from the public internet, such as a private Kubernetes cluster | `inline`, with the key set uploaded |

- [ ] **Test every URL that Anthropic will fetch.** It must use `https`, port 443, and a public DNS hostname that resolves to public IP addresses. IP literals are not accepted.
- [ ] **Know which URLs are exempt.** Those constraints cover fetched URLs only. With `explicit_url` or `inline`, Anthropic compares `issuer_url` as a string, so it may name an internal host. The JWKS endpoint given in `explicit_url` mode is still fetched and must meet the constraints.